The Motley AI plugin for Claude lets users set up and curate their semantic layer, the shared metric definitions, dimensions and table relationships over a connected business database. The work includes describing tables, defining metrics such as revenue or active customers, and verifying them against real questions. One condition applies: editing semantic definitions requires the editor role.